**`server.tool`, `server.resource` and `server.prompt` are removed in v2**

`server.tool(...)`, `server.resource(...)` and `server.prompt(...)` are methods from v1 of the Model Context Protocol (MCP) TypeScript SDK, the `@modelcontextprotocol/sdk` package. SDK v2, published as `@modelcontextprotocol/server`, removed all three. The SDK v2 guide in Anthropic's mcp-builder skill names their replacements as `registerTool` for tools, `registerResource` for resources and `registerPrompt` for prompts.